**Textbook passage: thinking, effort and speed in the Claude lineup**

Adaptive thinking is a mode in which a Claude model decides for itself how much to think before it answers. The developer influences that decision through the effort parameter. Earlier models offered extended thinking, a manual mode controlled by `budget_tokens`. Claude Mythos 5.2, available only to verified organizations, uses the adaptive mode, and it is always on.

The lineup differs in two details. Claude Fable 5.2, Claude Mythos 5.2, Claude Opus 5.6 and Claude Sonnet 5.6 all carry the label "Adaptive (always on)", whereas Claude Haiku 5.5 is labeled only "Adaptive". Default effort on the Claude API also splits the group: `high` for Fable 5.2 and Mythos 5.2, and `medium` for Opus 5.6, Sonnet 5.6 and Haiku 5.5. A comparison that leaves effort unset therefore runs Mythos 5.2 and Opus 5.6 at different levels.

Effort matters for speed because thinking effort is one of three things that real latency depends on, along with prompt length and output length. Anthropic's comparative latency ratings are not timings; they rank models against the current lineup. Mythos 5.2, Fable 5.2 and Opus 5.6 are rated Moderate, Sonnet 5.6 is rated Fast, and Haiku 5.5 is rated Fastest.

A developer who finds Mythos 5.2 too slow for a task has several options. The prompt, the requested output and the effort level can each be adjusted. A model with a faster rating can take over the task. Fast mode is the option that keeps the model the same: it produces faster output from Mythos 5.2 in Messages API requests and is billed at premium pricing.